**The `scripts/` directory and repeated helper code**

The `scripts/` directory of an Agent Skill is where to bundle a helper script that eval runs keep recreating. The signal to watch for is repetition: every test run independently writes a similar helper, such as a chart builder or a data parser. When that happens, add the script to `scripts/` as part of the skill. This guideline, "Bundle repeated work", is one to include when asking an LLM to propose improvements to the skill.